Elena, a technical writer, keeps her work in a plain `~/clients` folder with no version control at the top. She trusted that folder in Claude Code, then started an interactive terminal session in `~/clients/acme`. The pre-approvals in that subfolder's `.claude/settings.json` aren't taking effect.

Outside a git repository, Claude Code keys workspace trust on the directory it was started from. The trust applies when she runs `claude` in any subdirectory, apart from a nested git repository such as a clone.

Inherited trust is partial. In an interactive terminal session, each such subdirectory counts as a folder whose parent she trusted, and that trust doesn't extend to the allow rules or additional directories in the subdirectory's `.claude/settings.json`. To use them, Elena accepts the trust dialog, which appears again in `~/clients/acme`. A cloned repository under `~/clients` needs its own trust.